With server-side compaction, a beta feature of the Claude API, the context window limit no longer marks the end of a conversation. The feature summarizes earlier parts of the exchange automatically, and the work happens on the server. The conversation can then go on past the point where the context window, which holds the history plus Claude's new output, would otherwise have filled up. The beta covers Claude 4.6 and later models and Claude Mythos Preview.